A new associate has come from a consulting job and is running her first auction of a company. She wants a checklist of the checkpoints from the first signature to the last, in order.

The deal-tracker skill in the investment-banking plugin of Anthropic's anthropics/financial-services repository has Claude track a table of 18 milestones per deal. CIM means Confidential Information Memorandum, NDA non-disclosure agreement and IOI indication of interest.

1. Engagement letter signed
2. CIM / teaser drafted
3. Buyer list approved
4. Teaser distributed
5. NDA execution
6. CIM distributed
7. IOI deadline
8. IOIs received / reviewed
9. Shortlist selected
10. Management meetings
11. Data room opened
12. Final bid deadline
13. Bids received / reviewed
14. Exclusivity granted
15. Confirmatory diligence
16. Purchase agreement signed
17. Regulatory approval
18. Close